Every Friday, a sales manager named Oyelaran pastes the same long block of instructions into his team's chat app to get a pipeline summary. He keeps the text in a sticky note. He asks the team's developer whether he could start the whole routine by typing a short command or picking it from a menu.

The Model Context Protocol (MCP) primitive for this is the prompt. Prompts are predefined workflows, and they are user-controlled: the user decides when to run them. They are triggered through UI interactions such as button clicks, menu selections or slash commands.

The developer can define the summary routine as a prompt on the MCP server and connect it to one of those interactions. Oyelaran remains the one who starts it, unlike a tool, which Claude calls, or a resource, which the app fetches.